Optimization and self-serving efficiency are what much AI is built around, in the view of Colenso BBDO's Chief Strategy Officer, Rob Campbell. He described one product differently, as "created for inclusivity and understanding," and said this unlocks potential for brands that most marketing AI models fail to even recognize. The product was brand.ai, a brand management platform running on Claude, which Campbell said was "born with the desire to liberate." His remarks appear in an Anthropic customer case study.